# Review: a `language` setting that voice dictation in Claude Code can't use

A colleague enabled voice dictation in the Claude Code CLI and wants to dictate in Vietnamese. Their proposed settings:

```json
{
  "language": "vietnamese",
  "voice": {
    "enabled": true,
    "mode": "tap"
  }
}
```

**Comment 1: the key is right.** Dictation reads `language`, the same setting that controls the language of Claude's responses. When it is empty, dictation uses English. The Claude Code VS Code extension adds one step: with `language` empty, it consults VS Code's `accessibility.voice.speechLanguage` setting and only then defaults to English.

**Comment 2: the format is right.** The value can be a language name or a BCP 47 language code, and it can be set in `/config` as well as directly in settings.

**Comment 3: the value isn't supported for dictation.** The 20 supported languages are Czech (`cs`), Danish (`da`), Dutch (`nl`), English (`en`), French (`fr`), German (`de`), Greek (`el`), Hindi (`hi`), Indonesian (`id`), Italian (`it`), Japanese (`ja`), Korean (`ko`), Norwegian (`no`), Polish (`pl`), Portuguese (`pt`), Russian (`ru`), Spanish (`es`), Swedish (`sv`), Turkish (`tr`), and Ukrainian (`uk`). Vietnamese is absent, so `/voice` warns when it enables dictation and falls back to English for transcription. The fallback doesn't touch Claude's text responses.

**Suggested change.** Either keep the value and dictate in English, or choose a language from the list, knowing that Claude's response language follows the same setting. A supported value looks like this:

```json
{
  "language": "japanese"
}
```